**Worked Example: Following an Alert Through a Security Operations Message Bus**

To show where the message bus pattern excels, Anthropic's April 10, 2026 post "Multi-agent coordination patterns" describes an example system that automates security operations. In a message bus, agents publish events and subscribe to topics, and a router hands each message to the agents whose subscriptions match.

An alert moves through the example like this:

1. Alerts arrive from multiple places, and a triage agent classifies each one by severity and type.
2. A high-severity network alert goes to a network investigation agent. A credential-related alert goes to an identity analysis agent.
3. The investigating agent may publish an enrichment request, which a context-gathering agent fulfills.
4. Findings flow to a response coordination agent, which determines the appropriate action.

When threat categories evolve, a team can add a new agent type. It starts receiving relevant work through its subscriptions, and existing connections stay as they are. Teams can also develop and deploy the agents independently.

An orchestrator-subagent design, in which one lead agent dispatches tasks and synthesizes results, fits less well here. Anthropic advises that design when the sequence of steps is known in advance, as in a code review system that receives a pull request, runs checks and synthesizes results. The security system cannot predict which alerts will arrive or which investigation paths they will require. An orchestrator covering a widening variety of cases accumulates conditional logic, and a message bus makes that routing explicit and extensible.

The price appears during debugging. One alert may trigger a cascade of events across several agents, so reconstructing its path requires careful logging and correlation, which is harder than reading an orchestrator's decisions in order.